# `mcpPersistentAlwaysAllowEnabled` and plugin server approvals

`mcpPersistentAlwaysAllowEnabled`, when set to `false` in Claude Desktop on 3P, takes **Allow for all tasks** off the approval prompt for plugin MCP server tools and stops Claude from using approvals that users already saved with that button. Administrator settings outrank these user approvals in another way too: if a tool carries `"ask"` or `"blocked"`, Claude doesn't use the saved approval for it.